A marketing agency keeps the written guidance for its Slack assistant in a text file and wants each approved edit pushed automatically. The developer also needs to know what happens when an update has no new guidance in it.

The Claude Tag API (beta, Claude Enterprise organizations only) handles this through Update Bundle. A Bundle holds a name, a description and instructions, and the field to send is `instructions` (`Instructions` in C# and Go). What the JSON body carries decides the result:

- Text replaces the instructions with no trimming, so leading or trailing white space in the file is kept.
- An empty string or `null` clears them.
- Leaving the field out changes nothing.

```json
{"instructions": "Use the client's brand name in full."}
```

An update that should preserve the guidance simply omits the field.